**The `tools` field in a Claude Code subagent configuration**

The `tools` field in a Claude Code subagent's configuration file determines which tools that subagent can access, including specific MCP tools. It can be used in two ways. Omitting `tools` makes the subagent inherit all tools from the main thread. Filling it with individual tools, written as a comma-separated list, gives more granular control over what the subagent may use.